Search of earlier chats and tasks is available in Claude Desktop on third-party (3P), the mode that routes inference through an organization-configured provider, in Claude Desktop 19.56994.0 or later. It lets Claude search the user's earlier chats and tasks on the device. Whatever Claude reads becomes part of the conversation, and the conversation goes to the organization's inference provider.